A manufacturing supervisor at a life sciences company oversees a procedure that begins with an analysis, moves to an assessment, and ends with completed forms. Handing work from stage to stage eats his staff's time, and he asks whether software could carry the whole chain. Bluenote's multi-step workflow agents, one of three agent types the company built using Claude, are designed for that shape of work. Anthropic's case study on Bluenote says they automate complex processes from start to finish. Across multiple stages, they handle analyses, assessments, and the generation of documents or forms. Two conditions in that description matter to the supervisor: the agents operate with minimal supervision, which is different from none, and they do so while maintaining strict regulatory compliance.